**Locating nested values in a spend limit increase request**

An `expires_at` timestamp, a `spend_limit_increase_request_id` and a `reverts_to` object such as `{"amount": "50000", "type": "amount"}` appear together in the Claude API's example response for the beta organization endpoint `GET /v1/organizations/spend_limit_increase_requests`. Their parent object is `spend_summary.auto_raise`. An object of the form `{"type": "user", "user_id": "user_..."}` shows up twice at the same level as `auto_raise` in that example, once as `spend_summary.scope` and once as `spend_summary.source`.